# Worked example: an agent that writes, runs and repairs tests

**Goal.** Using the Python Claude Agent SDK, get unit tests for a module named `utils.py`, have them executed, and have failures fixed in the same run.

**Reasoning.** Running tests means executing commands in the terminal, which is the job of the built-in `Bash` tool. Adding `"Bash"` to `allowed_tools` pre-approves it. We also want a consistent coding style, so we add a custom system prompt through the `system_prompt` field.

```python
import asyncio
from claude_agent_sdk import query, ClaudeAgentOptions, ResultMessage


async def main():
    async for message in query(
        prompt="Write unit tests for utils.py, run them, and fix any failures",
        options=ClaudeAgentOptions(
            allowed_tools=["Read", "Glob", "Bash"],
            permission_mode="acceptEdits",
            system_prompt="You are a senior Python developer. Always follow PEP 8 style guidelines.",
        ),
    ):
        if isinstance(message, ResultMessage):
            print(f"Done: {message.subtype}")


asyncio.run(main())
```

**What each setting contributes.**

- `allowed_tools` approves `Read`, `Glob` and `Bash` in advance. It is a pre-approval list, so other tools remain callable, subject to the permission mode.
- `permission_mode="acceptEdits"` auto-approves file edits, such as the fixes this task calls for.
- `system_prompt` states the role and style rule once, apart from the task itself.

**Variation.** A task like this one reads, edits and executes. The tool set that covers all three is `Read`, `Edit`, `Bash`, `Glob`, `Grep`, which gives an agent full automation. To hold the agent's built-in tools to exactly those five, supply them through the `tools` option.